**Shutdown of `claude self-hosted-runner orchestrator`**

The `claude self-hosted-runner orchestrator` process in a Claude Code self-hosted environment has shutdown timings of its own. You size them through `--shutdown-drain-sec` and the orchestrator's own stop timeout, meaning the time its supervisor waits after `SIGTERM` before killing it. The timings that apply to runners, the processes that execute cloud sessions, don't carry over to it; the 80 seconds a runner logs at default settings describes runners only. Self-hosted environments are in public beta, limited to Team and Enterprise plans.